The `/claim-chart` skill in Anthropic's litigation-legal plugin maps the elements of a claim against a target. A target can be an accused product, prior art, an evidence corpus, or a chart under review. Once the mapping is done, the skill produces its priority output, which depends on the mode: a gap list in civil mode and a needs-evidence list in patent mode.